**Node.js versions in Claude Code cloud sessions**

Node.js is pre-installed in Claude Code cloud sessions in two versions: 22, the default, and 24. The toolchain includes npm, yarn, pnpm, bun, eslint, prettier, and chromedriver. Selecting version 24 requires `/opt/node24/bin` to be first on `PATH` in the same command that runs `node`:

```bash
export PATH=/opt/node24/bin:$PATH && node --version
```

Bun carries a caveat. It is installed, but it has known proxy compatibility issues when fetching packages.